**Document Recovery after Office closes**

The Document Recovery pane is the place to look when Office closes during a Claude for M365 request. Reopen the file and check for the pane to recover your work. Excel has a second route as well: File, Info, Manage Document, Recover Unsaved Workbooks. Once the file is open again, start a new chat with Claude and make the request smaller than the one that was running.